Valuation content for pages 31-40 of the final research report comes from two places. The prose sits in Task 3's markdown file, opened with the Read tool and divided by the headers DCF Analysis, Comparable Companies and Price Target. The numbers sit in Excel tabs that Task 3 added to Task 2's model workbook, and the XLSX skill reads them to feed the tables. Combining the copied analysis with that data into Section 4, Valuation Analysis, is Phase D of Task 5 (Report Assembly) of the initiating-coverage skill in Anthropic's financial-services repository.